**`Sdk.CreateTracerProviderBuilder()` for tracing the Anthropic C# SDK**

`Sdk.CreateTracerProviderBuilder()` begins the OpenTelemetry setup for the Anthropic C# SDK, the .NET client for the Claude API. The builder produces a tracer provider, the object that collects spans (timed records of operations). Chaining `.AddSource("com.anthropic.sdk.csharp*")` makes the provider pick up the SDK's spans, and `.AddConsoleExporter()` prints each one to the console.

```csharp
using OpenTelemetry;
using OpenTelemetry.Trace;

using var tracerProvider = Sdk.CreateTracerProviderBuilder()
    .AddSource("com.anthropic.sdk.csharp*")
    .AddConsoleExporter()
    .Build();
```